**Where elicitation appears in Claude chat and local Claude Code sessions**

Elicitation requests, forms and links from a remote Model Context Protocol (MCP) server on specification version 2026-07-28, appear in places that include:

- Chat on claude.ai and the desktop and mobile apps, when the call declares `elicitation`
- Interactive Claude Code terminal sessions and local sessions in the desktop app's Code tab, for servers added to Claude Code directly
- Local Code tab sessions, for servers added as connectors, when the call declares `elicitation`
- The Claude Code extension for VS Code, version 2.1.346 or later

Older mobile app versions don't always show a request, so update before testing.